Use `id` as the key of your stored Safety Cases, and update the existing record whenever that `id` appears again. Anthropic's Safety Cases API (beta, part of the Compliance API) returns cases that a polling job may already hold, for two reasons. First, results include Safety Cases slightly older than the time sent in `updated_at[gte]`. Second, a case comes back when it closes or when it gets a Safety Notice, which is a message from Anthropic. Matching on `id` keeps one current copy of each case.